**A Slack data agent as a shared read replica**

Claude Tag is the foundation of Anthropic's data analytics agent in Slack, and the company's data team describes such an agent as "a shared read replica of your governed warehouse". In an article dated August 13, 2026, the team called this its general posture and said it tries to scope the agent's permissions accordingly. The agent queries as a service account, so its data access is shared by everyone who can mention it.